**Immediate escalation to criminal counsel**

One kind of subpoena calls for criminal counsel right away instead of an in-house triage: a subpoena from a grand jury, which is a criminal matter. In Anthropic's claude-for-legal repository, the litigation-legal plugin's `subpoena-triage` skill builds this into its classification step. It places grand jury subpoenas on a different path, outside its own scope, and instructs Claude to flag them for escalation immediately.